A developer on macOS, Windows, or Linux who wants to try a Model Context Protocol (MCP) server in a client application can use Claude Desktop, since the app is offered on all three platforms. It is not the only option, because many MCP clients exist and Claude Desktop is just one of them. Someone working in a different client should consult that client's own documentation for its logs and connection state.